Olivia, an Owner of a publisher's Claude Enterprise organization, hears that a full download of the company's Claude data was requested last month. She wants to know whether it was only begun or actually finished.

Claude Enterprise audit logs mark organization data exports with a pair of events. `org_data_export_started` is written when the export starts, and `org_data_export_completed` is written when it completes. Comparing the `created_at` values of the two rows shows Olivia when each step was logged. Neither event has an entity type, and both were added on July 15, 2025.

Last month falls within the 180 days that an audit log export covers. She triggers it from Organization settings > Data and Privacy with "Export logs" and downloads the file from the emailed link within 24 hours. Only Enterprise organizations have audit logs.